# Pulling and Receiving Meeting Data in the Zoom Plugin

The anthropics/knowledge-work-plugins repository on GitHub contains a partner-built Zoom plugin, a Claude plugin for planning, building and debugging Zoom integrations. One of its use-case guides, "Meeting Details with Event Subscription", is stored at `skills/general/use-cases/meeting-details-with-events.md` and describes a common integration pattern with two halves. An app first asks the Zoom REST API for information about a meeting. It then receives real-time updates through webhooks, which are HTTP requests that Zoom sends to the app's endpoint, when a meeting starts or ends or when participants join or leave.

Each half corresponds to one skill, and the guide chains the two in a fixed order. The **zoom-rest-api** skill comes first and retrieves the meeting details. The **webhooks** skill comes second, and its purpose is to subscribe to meeting events and receive them.

The work also divides by time. A setup phase happens once, and it consists of configuring event subscriptions. The runtime phase follows: the app calls `GET /meetings/{meetingId}`, stores meeting info such as the topic, host, settings and `join_url`, and then receives the meeting's events by webhook.

Several harder problems are named in the guide but handled elsewhere. It classes token refresh locks, retries, queue-based webhook handling, and circuit-breaker and reconciliation fallbacks as implementation-heavy orchestration patterns, and points readers to three reference files in the plugin:

- `automatic-skill-chaining-rest-webhooks.md`
- `meeting-webhooks-oauth-refresh-orchestration.md`
- `distributed-meeting-fallback-architecture.md`